**I've used keyword difficulty scores from more than one data vendor for years, and I assume the keyword-difficulty skill from Automations.app looks at real search results as well as a vendor number. Right?**

Right. The keyword-difficulty skill, part of Automations.app's Keyword Research Skills plugin in the Claude marketplace, is listed as evaluating ranking feasibility from both vendor keyword difficulty and local SERP evidence. SERP stands for search engine results page, so the second input comes from the results themselves. The listing says to use the skill to compare attainable topics without mixing provider scales, which matters in your case, since you work with scores from more than one vendor.